**Q: I'm new to connectors but I've already been using TwinMind for my meetings. I assume I need to create a separate account to use it with Claude?**

You don't need a new TwinMind account. The TwinMind connector for Claude works with the one you already have, and the app's Claude marketplace listing states this directly: "Works with your existing TwinMind account." TwinMind is an AI meeting memory app that captures and transcribes meetings, and the connector is the piece that lets Claude search your meeting notes and summaries, retrieve your tasks and action items, and fetch complete transcripts.